By default, a model gateway receives the credential from a self-hosted Claude Managed Agents server in this form:

```
Authorization: Bearer <credential>
```

If your gateway reads the credential from a different header, name that header in `inference.credentials.send_as.header`. The server then sends the credential with no word in front of it by default. To choose a preceding word yourself, set `inference.credentials.send_as.scheme`. Both keys belong to the settings that apply only when `inference.provider` is `gateway`.